During code review at a ride-sharing company, an engineer notices that a helper function rebuilds the request URL for every page. It recalculates "four hours ago" from the server's local clock each time and leaves out the sort order after page one.

A scheduled read of Security posture activities from the Compliance API Activity Feed has to hold one query steady from the first page of a run to the last. In practice:

- Work out `created_at.gte` once, when the run starts.
- Express it in UTC and URL-encode it.
- Repeat the same filters, such as `activity_types[]=org_security_control_attestation_updated`, on each page request.
- Repeat the same `order`, which is `order=asc` in this loop.

The part that changes between pages is `after_id`, taken from the previous page's `last_id`. The fix is to build the query string before the loop and reuse it.